**Does tool search index my tool definitions on Anthropic's servers?**

*Since `tool_search` runs server-side, I imagine it builds an index of my tools and keeps it between calls. True?*

It keeps nothing between calls. The tool search tool is a server-side tool that Anthropic runs when you call `/v1/messages` with `tool_search`. On each call it searches the tool definitions contained in that request, in memory, and nothing is stored after the response.

In the Claude Messages API, tool search is eligible for zero data retention (ZDR), under both Legacy ZDR and the beta Enterprise Frontier Safeguards ZDR. It is not HIPAA eligible. If your organization has HIPAA readiness enabled, don't send protected health information (PHI) through it, and don't rely on the API to block it.